The Claude Tag API covers four kinds of work through its `/v1/organizations/claude_tag/` endpoints: reading Claude Tag settings on Slack channels and Slack workspaces, changing them, showing which settings apply in a channel and where each comes from, and attaching Access bundles. It became available in beta on October 23, 2026, with the `experimental-claude-tag-2026-10-21` beta header. Claude Enterprise organizations could use it, and Claude Platform (Claude Console) organizations could not.